**The help links on my site open a new tab everywhere else, but they do nothing when the site is inside my MCP App in Claude. How do I get them working?**

A website loaded in an `<iframe>` inside an MCP App inherits the sandbox of the view around it, the view being one rendered instance of your app's UI in Claude. The browser also treats the site as a third-party frame. As a result, `window.open()` calls and `target="_blank"` links don't open anything.

Route the link through the view in two steps. First, have the site post a message to the view. Second, in the view's script, verify the message's `event.origin`, and only then send `ui/open-link` to open the link.